`/api/session` is the route that issues a fresh Claude Managed Agents session when the road trip planner page is reloaded. In this quickstart from anthropics/claude-quickstarts, a 403 from the stream, the chat or the stop button means the cookie names a session the app's planner did not create, or one that was archived. Reloading is the fix. Archived sessions cannot take another message, so a chat that resets to an empty trip after a teardown is expected.